**A note to a teammate who is taking over our session workers**

Welcome to the rotation. You now own the processes that poll our Claude Managed Agents queue and run each session's tool calls on our own hosts. They are the prebuilt self-hosted workers from the TypeScript SDK, and there are four things I wish I had known in my first week.

First, the workers are a beta feature no matter which model the agent uses. The Managed Agents API shows Beta status against "All models", so an agent on Claude Opus 5.6 and an agent on Claude Haiku 5.5 sit under the same label.

Second, the label does not depend on the platform. Claude Platform on AWS and the Claude API share one listing for these workers, which reads beta, on all models. If someone asks whether AWS has narrower model coverage, the listing says that it does not.

Third, there is a single required beta header to remember:

```text
managed-agents-2026-04-01
```

No second header is listed as required for prebuilt self-hosted workers, so you do not need to hunt for one that is specific to self-hosting.

Fourth, the data handling terms for Managed Agents name three endpoints, which are `/v1/agents`, `/v1/sessions` and `/v1/environments`. None of them is HIPAA eligible. They are also not eligible for zero data retention (ZDR), apart from self-hosted Managed Agents under Legacy ZDR. When you describe our system in writing, quote that sentence with its exception, since "self-hosted" alone is only half of the condition.